Kodif runs Claude through Amazon Bedrock, and the customer support automation company found the implementation straightforward, needing minimal engineering resources. "It's just as easy as hitting the API," said CEO Chyngyz Dzhumanazarov. Anthropic's case study adds two more points. The security and reliability of Claude in Bedrock proved essential for serving clients in industries where data protection is paramount, and Bedrock's infrastructure lets Kodif rapidly test and implement new Claude models as they are released.